**Q: Which tools does the Bajaj Finance connector expose to Claude? Exact names, please.**

Eleven tools appear in the Bajaj Finance connector's Claude marketplace listing:

- `customer_details`
- `customer_relations`
- `emi_card_details`
- `loan_dues`
- `loan_flexi`
- `loan_summary`
- `product_constraints`
- `product_faq`
- `product_info`
- `product_master_list`
- `show_emi_card`

By name, two begin with `customer_`, three with `loan_` and four with `product_`, while the remaining two mention the EMI card. The connector links Claude to a user's Bajaj Finance account so that the user can check loans, dues and the EMI Network Card in plain language. It is read-only as a whole: it retrieves information but never makes payments, changes the account or submits applications on the user's behalf.